**Q: We're rolling out Chat, Claude Code and Claude Cowork together. Surely one generic "how to prompt Claude" intro works for all three?**

Only partly. Anthropic's AI Fluency Index, which studies how people get better at using Claude, found that fluency has a shared structure across the three surfaces but that each product has its own entry point. The research calls that entry point the signature move: the gateway behavior that, when present, lifts the other fluency indicators most reliably. For Chat it is iterating through follow-up turns. For Claude Code and Claude Cowork it is clarifying the goal before Claude starts working. Onboarding should teach the relevant product's signature move first, so your Chat session should open differently from your Claude Code and Claude Cowork sessions.